**Q: I assumed a Managed Agents client has to answer custom tool calls one after another, and that a failed send kills the run. Is that just how it works?**

Neither limit applies to the reference custom tool loop for Claude Managed Agents (beta) in TypeScript, the production pattern for clients that run their own tools. It answers calls side by side and retries failed sends. Stopping on a failed send is a limit of the simple streaming loop.

The reference loop raises the SDK's retry count:

```typescript
const sessions = client.withOptions({ maxRetries: 10 }).beta.sessions;
```

Its send helper also waits 10 seconds and tries again on 408, 409, 429, 5xx and API errors with no status. It throws on 401 or 403. Other statuses below 500 cause it to log and drop the event, since a retry can't change that answer.